How widely should one customer-managed encryption key (CMEK) be usable on Claude Platform on AWS? The broadest answer is every workspace in the AWS account. The narrowest restricts all calls, even `kms:DescribeKey`, to workspaces you name. Between them sits the choice that Anthropic's sample policy makes: encryption and decryption are limited to named workspaces. You express any of the three through the conditions in the AWS KMS key policy. If you name workspaces, don't omit any that the key is attached to already.